**Mutual TLS (mTLS) in MCP configuration**

Mutual TLS (mTLS) involves client certificates, which some enterprise services require. According to the plugin-dev MCP authentication reference, it is not directly supported in the Model Context Protocol configuration of a Claude Code plugin. The workaround that the reference gives is to wrap the service in a stdio server that handles mTLS, passing the certificate and key as arguments and the service address through `env`.

```json
{
  "secure-api": {
    "command": "${CLAUDE_PLUGIN_ROOT}/servers/mtls-wrapper",
    "args": ["--cert", "${CLIENT_CERT}", "--key", "${CLIENT_KEY}"],
    "env": {
      "API_URL": "https://secure.example.com"
    }
  }
}
```